**Replacing home-made file rendering in a sales reporting tool**

The developer of a sales reporting tool asks Claude on Amazon Bedrock for text, then turns it into slide decks and spreadsheets with hand-written scripts. She also runs her own container for code that Claude writes, and she wants a clearer view of her quota.

Moving to Claude Platform on AWS, the Anthropic-operated platform accessed through an AWS account, adds four things that match these needs:

- **Agent Skills for document generation** cover PowerPoint, Excel, Word and PDF, which addresses the decks and spreadsheets.
- **Code execution** runs in Anthropic's managed sandbox, in place of her own container.
- **The Claude Console** gives quota visibility and usage analytics. She signs in to it through the AWS Console.
- **Direct Anthropic support** comes with the platform.

All four are gains of the migration from Amazon Bedrock to Claude Platform on AWS.